Shutting a laptop partway through a job does not halt the work when that job is running in a remote session. Anthropic introduced this behavior, in beta, on July 7, 2026, stating that sessions "now run remotely, in beta, so work continues when you close your laptop." The sessions it was describing belong to Claude Cowork, which the same changelog entry made available on web and mobile.